**We have a PHP service and a Ruby service on Claude Managed Agents. A colleague wants to strip `type` out of every request because "the SDK fills it in now." True?**

Only for requests built from SDK classes. For Claude API version `2026-10-21`, a required `type` with a single possible value is handled like this:

| How the request is written | `type` |
| --- | --- |
| PHP `with()` call | Must be removed, because `with()` no longer takes it |
| Ruby SDK v2 model instance | Has a default and can be left out |
| PHP array | Still needed |
| Ruby hash | Still needed |

In Ruby v2, for instance, this is complete:

```ruby
Anthropic::Beta::Sessions::BetaManagedAgentsTextBlock.new(text: "Hello Claude!")
```

Arrays and hashes did not change in this upgrade, so leave their `type` keys in place.